The Lifesight connector for Claude returns results that include units and provenance, according to Lifesight's listing in the Claude marketplace. Provenance here means where a result came from. The listing makes a second claim about the same results: data that is unavailable, and any limitations, are clearly identified. Both statements are Lifesight's own description of its marketing measurement connector.